**Found `interleaved-thinking-2025-05-14` in an old config file. What is it, and who still needs it?**

That string is the beta header for interleaved thinking, Claude's reasoning between tool calls. Two models still depend on it: Claude Opus 4.5 (`claude-opus-4-5-20251101`) and Claude Haiku 4.5 (`claude-haiku-4-5-20251001`). They interleave only when the beta is combined with extended thinking, so the header alone isn't enough, and extended thinking is deprecated.

If the config targets either of those IDs, keep the header for as long as you want thinking between calls. With adaptive thinking on a model such as Claude Opus 5.6, interleaved thinking comes included: it's on by default in the Messages API and always on in Managed Agents.